Oren's startup sells a hosted coding assistant. His prototype runs every customer's agent on one shared server with default options, and he wonders whether one customer's session could be shaped by another's leftovers or by the server's own configuration.

It could. Default `query()` options in the Claude Agent SDK should not be relied on for multi-tenant isolation. Some inputs are read regardless of `settingSources`, the option that selects user, project, and local settings, so a process can pick up host-level configuration and per-directory memory.

For a multi-tenant deployment, Oren does three things:

1. He runs each tenant in its own filesystem.
2. He sets `settingSources: []` (`setting_sources` in Python).
3. He sets `CLAUDE_CODE_DISABLE_AUTO_MEMORY=1` in `env`.

Server-managed settings remain. They are fetched when the process authenticates with an organization credential, and filesystem isolation does not remove them.